Gareth coordinates volunteers for a food bank. He would like a Zoom chat message that shows a photo of the pickup site, lets a volunteer choose a shift from a list, and offers a button to confirm. He asks a programmer friend whether chat messages can hold all of that.

They can when they are sent through the Zoom Chatbot API, the bot-type integration for Zoom Team Chat. The `build-zoom-team-chat-app` skill in the Zoom plugin for Claude lists rich cards as a feature of this API, with buttons, forms, dropdowns and images. Gareth's design uses three of the four: an image, a dropdown and a button.

The friend would send the card with `POST https://api.zoom.us/v2/im/chat/messages`, using a token from the `client_credentials` grant. The card appears as sent by the bot. The skill links to its card component reference at `references/message-cards.md`.